Developers who want to build on Twilio from within Claude Code can install a marketplace plugin that bundles Twilio's skills together with the Twilio docs MCP server. Both pieces arrive in a single package. That package is the Twilio plugin, which the Claude plugin marketplace lists at claude.com/marketplace/plugins/twilio-developer-kit under the name Twilio.